A contractor named Tomasz is reviewing two clients' Terraform files. Both send workspace transcript copies to outside storage, but one identifies the storage with a short prefixed ID and the other with something that looks like an Amazon bucket address. He wonders which file is wrong.

Both can be correct. In the Anthropic Terraform provider's `anthropic_beta_workspace` resource, `inference_data_privacy.transcripts_storage.external` takes one optional string, `external_storage_id`. This is the External Storage ID, and it starts with `estrg_`.

The exception applies through Claude Platform on AWS. There, storage whose `provider_config.type` is `aws` uses its bucket ARN as its ID instead, in the form `arn:<partition>:s3:::<bucket_name>`, where `<partition>` is the partition of the bucket's region. Tomasz should therefore check whether the second client works through Claude Platform on AWS and whether that storage's `provider_config.type` is `aws`. If both hold, the ARN is the expected value.